Timelines are something to request explicitly from Claude Opus 5.6. The API tells this model its approximate writing speed, and when it estimates the time for a task that it's given, it usually assumes that it will carry out the work itself. Its plans might also omit schedules and waiting periods, for example those of a rollout. A prompt that needs a timeline should ask for one and state who will do the work.